Adding a provider setting for AWS or Google Cloud to the Anthropic Terraform provider comes with a second task for the contributor. The breaking-change check tfcompat, which runs in CI on every pull request to anthropics/terraform-provider-anthropic, is given a seeds file when it starts, and the new setting calls for an entry there. That file is `tools/tfcompat/seeds.json`.